**Is the Claude Console really the only way to reach Anthropic Support as an API user?**

A teammate told me that API customers have to go through the Console to talk to Support, and that the Help Center is just for reading articles.

Your teammate has half of it. A Claude API user has two ways to contact Anthropic's Support team. The first is the Claude Help Center, where you click the message icon in the bottom right. The second is your Claude Console account, where you click your initials in the lower left corner and then pick "Get help." The Help Center therefore works as a contact route too, and you can use whichever of the two you already have open.